At each month's end, Sandra in finance analyzes a spreadsheet, builds slides from it, writes a memo and emails the result. To get AI help she copies cells into a browser tab, and she has to explain the same background again at every step.

Claude for Microsoft 365 fits this routine. It brings Claude into Excel, PowerPoint, Word and Outlook as a sidebar, so she can analyze, draft and edit inside the document she already has open. It also carries context from one app to the next. Sandra can analyze the figures with Claude in the Excel sidebar, move to PowerPoint to draft the slides, edit the memo in Word and write the cover email in Outlook, with the context following her across those apps and no separate browser tab to paste into.